**Which tools does the Capital Group plugin expose to Claude? Exact names, please.**

Capital Group's listing in the Claude Marketplace names three tools, meaning the functions that the plugin makes available to Claude:

- `research___knowledge_get_document`
- `research___knowledge_get_image`
- `research___knowledge_search`

All three begin with `research___knowledge_`, written with three underscores between `research` and `knowledge`. They differ in their endings, which are `get_document`, `get_image` and `search`. The plugin as a whole gives access to Capital Group's latest investment thinking, including its client-ready articles and charts, and it requires a Capital Group Capital Ideas Pro account.